After a week of sign-in trouble, Nadia finds her CRM connector's status in the Claude developer portal has changed to **Worth a look**, even though her tools rarely return errors of their own.

The health badge for a server published in the Claude directory (a beta metric) is based on request errors as a share of tool calls in the last 30 days:

| Status | Request errors |
| - | - |
| **Healthy** | 2% or less |
| **Worth a look** | above 2% |
| **Degraded** | above 5% |

Request errors include tool calls rejected for authentication problems and exclude errors a tool returns in its own result. Nadia's rejected calls count against the badge, so authentication is a sensible place to investigate. Errors her tools report inside their results don't change the status.